A wedding-planning startup's agent does dozens of small chores per couple, and the founder doesn't want to click through them. One group of tools is different: the ones that message vendors, where the planner insists on reading each message first. The founder also asks whether automated screening adds to the bill.

In Claude Managed Agents (beta), the recommended permission policy for most tools is `auto`, under which the server determines whether to allow a call, deny it, or ask you. On Anthropic-hosted Claude Managed Agents, these checks aren't billed.

The vendor-messaging tools need `always_ask`, which makes each call wait for approval. `auto` can run a call without approval, so it doesn't guarantee that the planner sees a message. Whenever a person must approve each call, choose `always_ask`.